**Q: Will someone reading the MCP spec pages be told that roots, sampling or logging are deprecated, and for how long they'll work?**

Yes. SEP-2577, the Model Context Protocol (MCP) proposal created on 2026-04-14, adds a `<Warning>` block after the title at the top of three draft specification pages: Roots and Sampling under client features, and Logging under server utilities. The Roots version reads:

```mdx
<Warning>
**Deprecated**: The Roots feature is deprecated as of this specification
version. It will remain fully functional in all specification versions released
within one year of the <YYYY-MM-DD> release. Each of those versions will
continue to support it for one year after its own release.
</Warning>
```

The Sampling and Logging blocks use the same wording with their own feature names. `<YYYY-MM-DD>` is a placeholder for the date of the deprecating release.